A team lead wants typos underlined in the Claude Code prompt box for everyone on her project, so she plans to commit the option to the repository's `.claude/settings.json`.

That is the wrong file for this key. The `spellcheck` setting has user or managed scope, so it belongs in each person's `~/.claude/settings.json` or in the managed settings that the organization deploys. Each machine also needs an installed checker: aspell, hunspell, or ispell.

A second rule matters when more than one tier sets the key: the block from the highest tier that sets it applies as a whole. A `color` written in a lower tier is not combined with an `enabled` or `language` from the higher one, so the winning block should carry every field that is wanted:

```json
{
  "spellcheck": { "enabled": true, "language": "en_GB", "color": "#ffaa00" }
}
```